**C# and PHP services here. Before we port them to Claude Managed Agents, what should I grep for to find web tool settings that won't survive?**

Three web search and web fetch fields from the Messages API are not available in Claude Managed Agents (beta): `max_uses`, `citations` and `cache_control`. An agent that depends on any of them loses that setting in the move.

The spelling depends on the SDK language. In C# and Go, search for `MaxUses`, `Citations` and `CacheControl`. In Java and PHP, search for `maxUses` and `cacheControl`, along with `citations`. Any match on a web search or web fetch tool marks a setting that you cannot carry over to the Managed Agents version of that agent.